**Tasks that call for a central workspace in Claude**

A kitchen renovation involves design ideas, budget calculations and a record of decisions. A personal budget involves spending patterns and financial planning. An educational course has materials to organize and improve, a product launch has a design that evolves from the first idea onward, and content creation needs consistency across platforms. All of these gather related information that Claude can use best when it sits together, and the Claude feature that centralizes it is a project.